**Can any admin export our company's Claude data, or only certain roles?**

*I'm an Owner on our Team plan and wanted to pull an export of the whole organization. A friend on Max said she exports her data all the time. Is that the same feature?*

No, those are two separate features. An organization data export is available only to the Primary Owner of a Claude Team or Enterprise plan, so being an Owner is not enough. Ask your Primary Owner to run it. Your friend is using the personal Claude data export, which is what individual users on the Free, Pro, Max, or Ultra plans use to get their own data.